**Migration guide: moving a Claude project in Java from Maven to Gradle**

Switching build tools leaves the coordinates of the Anthropic Java SDK unchanged, and only the notation differs. The SDK is the library that Java code uses to call the Claude API. It is published under the group `com.anthropic` with the artifact name `anthropic-java`.

*Before.* The Maven build spells the three coordinates out in separate elements:

```xml
<dependency>
    <groupId>com.anthropic</groupId>
    <artifactId>anthropic-java</artifactId>
    <version>3.24.0</version>
</dependency>
```

*After.* Gradle joins group, artifact and version with colons, so the whole element collapses to one line:

```groovy
implementation("com.anthropic:anthropic-java:3.24.0")
```

*Carry over the cloud artifact.* A project that reaches Claude through a cloud platform has a second SDK dependency to migrate. If the platform is Claude Platform on AWS, that dependency is `anthropic-java-aws`. It sits beside `anthropic-java` and does not replace it, so the new Gradle build declares both. Copy the name carefully: `anthropic-java-bedrock` is a different cloud artifact of the same SDK, added in the same manner, and the one meant for Claude Platform on AWS is `anthropic-java-aws`.

*Compare version numbers before the first build.* Each cloud artifact has to carry the version of the core library. With `anthropic-java` at `3.24.0`, that means `3.24.0` for whichever of these the project uses: `anthropic-java-aws`, `anthropic-java-bedrock`, `anthropic-java-vertex`, `anthropic-java-foundry`, or `anthropic-java-google-cloud`, which is in beta. If you retype the dependencies by hand, read the two version strings against each other once both declarations are in place.